**Case study: unfiltered helpers in Anthropic Sandbox Runtime's Linux sandbox**

**The requirement.** On Linux, Anthropic Sandbox Runtime (srt) keeps sandboxed code from opening new Unix domain sockets for local inter-process communication, except where explicitly allowed. The tool for this is seccomp BPF (Berkeley Packet Filter), which acts at the syscall level: `socket()` calls that would create an `AF_UNIX` socket are intercepted and return `EPERM`.

**The complication.** Some of srt's own processes need Unix sockets. Network bridging is done by socat processes that run inside the sandbox. srt therefore applies the filter in two stages. In the first, the outer bwrap (bubblewrap) builds the sandbox with its filesystem, network and PID namespace restrictions, the socat processes start inside it, and the wrapper holds until both are listening. The filter is applied for the user command in the second stage.

**The remaining exposure.** That ordering leaves processes running without the filter: bwrap's init, the shell wrapper and the socat helpers. The routes by which a filtered command might reach such a process include `ptrace` and `/proc/N/mem`.

**The resolution.** The user command is placed in a nested PID namespace, from which none of the unfiltered processes is visible or addressable. With the helpers unreachable by either route, the seccomp boundary does not depend on the host's `kernel.yama.ptrace_scope` setting and stays intact regardless of its value.